**We're on a non-Enterprise Claude plan. Which header unlocks the endpoints for swapping out a Slack Bundle's GitHub repos?**

No header does that for your plan. The endpoints that read and replace a Claude Tag Bundle's GitHub repositories belong to the Claude Tag API, which is available to Claude Enterprise organizations only. A Bundle here is the object that can give Claude access to GitHub repositories wherever it is attached in Slack.

For an organization that does have Claude Enterprise, the API is in beta, and its beta header is `experimental-claude-tag-2026-10-21`. Such an organization also needs an Enterprise Admin API key, with the `read:claude_tag` scope to read the repository lists and `write:claude_tag` to change them.